Claude for Word, Anthropic's add-in for Microsoft Word, received redesigned redlining in an update announced on December 16, 2026. Redlining here means showing edits as tracked changes. After the redesign, Claude's tracked changes are listed in one place where the user accepts or rejects them, and an expanded sidebar displays the edits next to the chat so the user can ask questions about any of them. Anthropic said its aim was to make Claude's edits easier to follow, especially for legal teams working on contracts.